**We switched Claude Desktop on third-party (3P) to a bootstrap server, and I assumed crash reports would keep going to Anthropic by default. Is that right?**

No, a bootstrap server reverses that default. When the app gets its configuration from a bootstrap server, essential telemetry (crash reports, error stack traces, and performance timings) and non-essential telemetry (product analytics) are each off unless the server's response sets the category's key to `false`. The keys are `disableEssentialTelemetry` and `disableNonessentialTelemetry`, and both count as `true` until your response sets them.

To send crash and error reports, return `disableEssentialTelemetry` as `false`. To send product analytics, return both keys as `false`, because `disableEssentialTelemetry` set to `true` also stops product analytics in Claude Desktop 20.24353.0 or later.